Microsoft Graph consent is what Claude for Outlook needs in order to check the Microsoft Purview sensitivity labels on email. A Microsoft 365 admin grants it. An organization on an Enterprise plan that intends to use sensitivity label blocking should have the consent granted before it blocks a label. If the order is reversed, received email shows "Can't check this email's label" in the task pane.